Elena leads a catering company's office and wants staff to ask Claude about upcoming orders held in the firm's booking system. She found a Claude Academy course on building an MCP server and wonders whether to take it herself or pass it to Raúl, the developer who maintains the booking system's API.

The course, at academy.claude.com/courses/build-an-mcp-server, is meant for developers who want to connect Claude to an API. An MCP server is what makes that connection, using MCP, the Model Context Protocol, an open-source standard. Raúl matches the intended audience: he is a developer, and the goal is linking Claude to the API he looks after. The course also expects learners to read Python and to have called an HTTP API before, so Elena can confirm those two points with him when she sends the link.